A paralegal at a kitchenware company handles two demand letters in one week. Counsel decides to do what the first sender asks and to leave the second unanswered. The paralegal wonders whether anything remains to be done on either file.

Three tasks remain on both, according to the `/ip-legal:cease-desist` skill in the ip-legal plugin of Anthropic's claude-for-legal repository. In receive mode, which triages an incoming cease-and-desist letter, the comply and ignore outcomes share one handoff. The skill tells Claude to log the decision in the matter history, to issue or confirm the legal hold, and to close the triage record. The route depends on the triage memo's recommendation and the user's confirmation. The memo labels the second path "Ignore + preserve", and the skill notes that ignoring a stated deadline entirely "is a choice, not a default."